# Test plan: successful Claude Fable 5.2 responses that still need attention

Each case below covers a Claude Fable 5.2 request that returns without an error status, although the application didn't get what it expected.

| Test | Condition | What to assert |
| --- | --- | --- |
| T1 | The safety classifiers decline the request | The handler sees HTTP 200, branches on `stop_reason: "refusal"`, and logs the policy area from `stop_details` |
| T2 | The refusal arrives before any output | Usage tracking counts it against rate limits and doesn't assume a zero charge |
| T3 | History contains a thinking block from an unlinked account | The request succeeds and the drop is recorded |
| T4 | A long, multistep task ends its turn early | The harness notices unfinished work |
| T5 | Many tool calls run in a row | The interface copes with little text to display |

**T2.** Billing for such a refusal varies with the refusal category. The rate limit effect doesn't vary.

**T3.** Thinking blocks, which hold the model's reasoning, are valid only in the producing account or one linked to it, for both Claude Fable 5.2 and Claude Mythos 5.2. The API discards a foreign block before the model gets it. Run this test on the Claude API or Claude Models on Google Cloud (Google managed) with the `thinking-binding-controls-2026-08-01` beta header, and expect `reason: "organization_binding_mismatch"` in `input_transformations`.

**T4.** Claude Fable 5.2 sometimes closes a turn with a list of remaining steps, an offer to continue, or a stop at an ordinary obstacle. Effort, the parameter that controls thinking depth, affects the frequency: this happens more at `low` and `medium`.

**T5.** Include the case where Claude Fable 5.2 issues its first tool call with no announcement of what it's about to do.